After a sign-off that took several rounds, `/claude-api build-eval` adds one more confirmation. In this `claude-api` skill workflow for building an eval of a Claude app, the sign-offs are the user's approvals of the inputs and of the grading method. Claude puts the final version into a single message and has the user confirm it again before building, since both sides easily lose track of what was agreed across many refinements.